# How Claude Tag's gateway connection check works

When an admin registers a gateway through Claude Tag's **Federated agent access** page, the **Connect a gateway** dialog tests the gateway first. The test is called the connection check. It consists of two requests, each an empty `POST` to the gateway address itself, such as `https://gateway.example.com`, with nothing appended after the host.

The two requests carry different tokens, and the gateway must treat them in opposite ways:

| Token presented | Answer that passes |
| :- | :- |
| A token whose subject isn't your organization | 401 or 403 |
| A token for your **Control subject** | Any 2xx status |

The first row tests whether the gateway keeps outsiders away. A 2xx answer there shows that the gateway's subject check is absent or incorrect. Such a gateway might accept tokens for a subject outside your organization, so it has to be repaired before it is connected, and skipping the check is not an acceptable way around the failure.

Any status other than the two expected ones counts as a failure. Redirects are included, because the check never follows them: the address has to answer the empty `POST` directly. A 503 fails as well, and from a gateway it usually means that `https://identity.anthropic.com`, where the signing keys come from, was out of reach.

Whatever went wrong, the dialog shows one message, which begins "The check didn't pass." The wording is identical for every failure and therefore doesn't reveal which of the two requests got the wrong answer, so the admin has to work through the possible causes. After a failed check on a new address, nothing has been registered.